Which number goes at the top of the report after tuning a Claude app for lower cost? Per-round winning scores do not qualify, because each was measured on the data that chose the winner, whatever name that split carries. A drop when moving from train to holdout is the normal outcome. The reportable number is produced by pre-registered confirm runs, which are kept distinct from the selection set.